**`send()`: one request function for every turn (Claude API, Python SDK)**

`send()` issues every request in Anthropic's multi-turn inventory agent. It takes no arguments, and the model, token limit, thinking configuration, system prompt and tool list it passes are identical from the first request to the last. `SYSTEM` holds the system prompt and `get_record` is the tool definition. The single thing that differs between calls is `messages`, a shared list that gets longer.

```python
def send() -> Message:
    response = client.messages.create(
        model="claude-opus-5-6",
        max_tokens=16000,
        thinking={"type": "adaptive", "display": "summarized"},
        system=SYSTEM,
        tools=[get_record],
        messages=messages,
    )
    return response
```